Role-based scoping of AI security server checks takes two forms in Claude Enterprise: inspect all members apart from certain roles, or inspect certain roles alone. Both belong to Inference hooks, the feature that holds a request for your server's allow or deny verdict. The forms are the two values of **Inspect**: **Everyone except excluded roles**, which is the starting value, and **Only selected roles**. Neither is available until you turn on **Limit by role**, the one switch that gates the **Who is inspected** section of the Inference hooks settings page.